**Which Zeeg skill fits the request? A decision guide**

The Zeeg plugin in the Claude marketplace includes the Zeeg connector and three skills named booking-operations, crm-hygiene and agent-tuning. All three act through the Zeeg MCP tools. The subject of a request shows which skill applies.

**Is the request about a meeting or a time slot?** That is the territory of booking-operations. The skill is meant for cases where the user asks to schedule someone, find a slot, or move or cancel a booking. It can book, reschedule, cancel or hand over Zeeg meetings. It also marks no-shows and finds open times.

**Is it about the quality of records?** Then crm-hygiene is the match. Its job is to keep the Zeeg CRM, the record of people and companies, clean. It looks for entries that are duplicated or incomplete, fills missing fields using booking and form context, and links people to the companies they belong to.

**Is it about how an AI phone agent handles calls?** The agent-tuning skill covers this. It directs Claude to review the calls of a Zeeg AI phone agent and propose concrete improvements in three areas: the agent's prompt, its greetings and its routing. Approval is a condition here, since the skill tells Claude to apply the suggestions that the user approves.

As a quick test, "find a slot for this customer" points to booking-operations, "check for duplicate companies" points to crm-hygiene, and "suggest a better greeting based on the agent's calls" points to agent-tuning.